**Splitting runtime context into separate text pieces**

*I want to hand my agent two unrelated facts mid-session as system context. Do I need to glue them into a single string, and what does the JSON look like?*

You can keep them separate. In Claude Managed Agents (beta), a `system.message` event has a `type` and a `content` array of text items, and the array accepts 1 to 1,000 of them:

```json
{
  "type": "system.message",
  "content": [
    {"type": "text", "text": "The release branch is frozen until Friday."},
    {"type": "text", "text": "The staging server is down for maintenance."}
  ]
}
```

At least one item is required, so an empty array falls outside the accepted range. The C# and Go SDKs name the field `Content`. The agent's primary model must support `system.message`, or the API rejects the event.